An organization Owner wants Claude to dig deeper into pull requests after a tricky bug got through. Her instinct is to switch to a different model, and she spends ten minutes searching the admin settings for a dropdown to do it.

She won't find one. Code Review, the feature on Team and Enterprise plans in which Claude reviews GitHub pull requests, picks the Claude models that its reviews run on, and its admin settings include no model choice.

The control she needs is the review level, which sets how thorough each review is. The levels are Quick, Standard (the default) and Deep, and a more thorough review costs more. As an Owner she can move to Deep for the most thorough pass, which takes the longest and costs the most, or go the other way with Quick for a lighter one.